**Q: In the clinical-trial-protocol skill, when does the sample size get worked out, and where do the trial details for it come from?**

Step 4 of the skill, part of Anthropic's life-sciences repository, tells Claude to do the calculation first: "BEFORE generating Section 9, perform sample size calculation." The trial details come from parts of the protocol already written. Claude is to read the primary endpoint description from Section 3 (Objectives and Endpoints) in `waypoints/02_protocol_draft.md` and classify its type. It then takes the study design from Section 4 (Study Design). After that, the skill has Claude ask the user for the statistical parameters suited to the endpoint type, such as an expected effect size or group proportions.